**Q: Our team already runs documents through Kolena Agents. Can I do that from a Claude conversation instead of switching tools, and whose account would it use?**

Yes. The Kolena plugin, listed in the Claude plugin marketplace, lets you send documents through your Kolena Agents from within a conversation. After you start a run, you can follow the processing as it happens and then read the results. The plugin works with your own Kolena sign-in, and your own Kolena permissions apply to what you do through it. In practice, the plugin covers three steps from the conversation: running documents through your Agents, tracking their progress, and reading what comes back.